The 2026 State of AI Agents Report, a guide on claude.com, found that startups and SMBs (small and mid-sized businesses) were significantly more likely than larger organizations to struggle with the human side of AI agent adoption. When asked about deployment challenges they had encountered or anticipated, 51% of them cited employee resistance or training needs. The same answer came from 38% of mid-market companies and 36% of enterprises.